**Moving a Claude Code session to the background while Claude watches a pull request**

A session in which `/ship` or `/steward` is running a watch (Claude's continued work on your pull request) can't be sent to the background as it stands. You first do what Claude Code asks, for example `/steward stop`, keeping in mind that this command ends the watch. Trying `/background` or the `←` key before that produces one of these responses: `A watch is on`, `The watch's limits still hold`, or `/ship is still starting`, with matching wording for `/steward`. Each response names the step to take.